Passing a token provider to the Anthropic SDK replaces the token file path in a GitHub Actions job that uses Workload Identity Federation (WIF) with the Claude API. The provider calls `ACTIONS_ID_TOKEN_REQUEST_URL` directly, an endpoint that remains valid throughout the job, to get GitHub's identity token. It is an option for jobs that outlast the Anthropic access token's lifetime. Java does not offer it, so a long Java job keeps the file named by `ANTHROPIC_IDENTITY_TOKEN_FILE` current by refetching.